**In Anthropic's sample federation rule for Okta, which values come from Okta and which from the Anthropic side? All the prefixes confuse me.**

Here is the example rule for Claude API Workload Identity Federation:

```json
{
  "name": "okta-pipeline",
  "issuer_id": "fdis_...",
  "match": {
    "subject_prefix": "0oa1b2c3d4e5f6g7h8i9",
    "audience": "https://api.anthropic.com"
  },
  "target": { "type": "service_account", "service_account_id": "svac_..." },
  "workspace_id": "wrkspc_...",
  "oauth_scope": "workspace:developer",
  "token_lifetime_seconds": 600
}
```

The `match` block describes the Okta token: `subject_prefix` is the service app's Client ID, found in `sub`, and `audience` is the URL set on your Okta custom authorization server. The prefixed IDs refer to Anthropic resources: `fdis_...` is the federation issuer, `svac_...` the target service account and `wrkspc_...` the workspace. The example also names the rule `okta-pipeline`, sets `oauth_scope` to `workspace:developer`, and uses a token lifetime of 600 seconds.